The `mcp` package of the Claude API Go SDK turns the tools of an MCP server into tools for the SDK's beta tool runner, which runs the tool use loop automatically. Because the SDK does this conversion, your code should not translate the server's tool schemas or results itself. The package has to be fetched before use:

```
go get github.com/anthropics/anthropic-sdk-go/v2/mcp
```